**Multi-turn chats as eval inputs for a Claude app: what gets scored?**

You have three options, and you should pin one down while defining the eval:

- The final response only.
- Each assistant turn independently.
- The trajectory as a whole, meaning the full course of the conversation.

Default to grading the conversation outcome. Choose per-turn grading only when you explicitly want it, because it has a blind spot: a turn may look fine in isolation while following from an earlier wrong turn, and scoring turns separately will mark it good even though the conversation went badly.